**`claude_chat_tags_updated` for sessions that continue a chat**

`claude_chat_tags_updated` is the Claude Compliance API Activity Feed activity recorded when tags change on a remote session that a chat continues in. For such a session it replaces `ccr_session_tags_updated`, the activity that otherwise reports tag changes on remote sessions. A Claude Enterprise integration that follows session tags needs to read both activity types.